Extended thinking, with its fixed `budget_tokens` budget, is the sole thinking type for six Claude models. Claude Opus 4.5 and Claude Haiku 4.5 support it and have no adaptive thinking. Claude Sonnet 4.5, Claude Opus 4.1, Claude Opus 4, and Claude Sonnet 4 also have only extended thinking, on the platforms that still serve them. The setting, selected with thinking type `"enabled"`, is deprecated on Claude Platform.